One position in a client's account can't be matched in the risk software, and a busy planner is tempted to type, "Just choose something similar so the numbers run."

The `/pre-meeting` skill in Anthropic's Claude for Financial Advisors plugin, which builds a client review prep document, doesn't allow that shortcut. It forbids saving a portfolio to the analytics platform that is built on positions the advisor didn't supply. A proxy, meaning a substitute for a position that wouldn't resolve, is never Claude's own pick, and the skill states that "being asked to choose one is not the advisor naming it." If the planner wants a substitute used, she has to name it herself. Any save to the analytics platform also needs her agreement, which Claude asks for once per conversation before the first save.